**Q: I've created an `McpServer` with the MCP TypeScript SDK in plain JavaScript. How do I actually give Claude something to call?**

Add a tool, meaning a function that your server offers to Claude, with `server.registerTool`. It takes three arguments: the tool's name, an object holding `title`, `description` and `inputSchema`, and a handler that runs when Claude calls the tool. This is `roll_dice` from Claude's MCP server quickstart, with `z` imported from `zod`:

```js
server.registerTool(
  'roll_dice',
  {
    title: 'Roll dice',
    description: 'Roll `count` dice with `sides` sides each. Returns each roll and the total.',
    inputSchema: {
      sides: z.number().int().min(2).max(100).describe('Number of sides per die (2-100)'),
      count: z.number().int().min(1).max(10).default(1).describe('How many dice to roll (1-10)'),
    },
  },
  async ({ sides, count }) => {
    const rolls = Array.from({ length: count }, () => 1 + Math.floor(Math.random() * sides));
    const total = rolls.reduce((a, b) => a + b, 0);
    return { content: [{ type: 'text', text: `Rolled ${count}d${sides}: [${rolls.join(', ')}] total=${total}` }] };
  },
);
```